The install name of a Claude Enterprise MCP tunnel on Kubernetes, normally `mcp-tunnel`, is used in every step and command and as the namespace. Reusing an existing install's name can replace the running stack. Pick another name containing `mcp-tunnel` when a stack already runs in the `mcp-tunnel` namespace or when you want a different release name. With Argo CD, also do so when an Application or an earlier install's namespace has that name, unless you reuse your files after a compromise. A new working directory lets an existing install keep its files.